**Check, wait and retry before escalating an Agent Proxy failure**

Confirming that the proxy's machine can get to the Anthropic API, waiting, and repeating the diagnostic is the fallback routine for Claude Code's self-hosted Agent Proxy. A failure that survives the second run goes to your Anthropic account team. Use this routine when `claude self-hosted-agent-proxy doctor` shows a failing `API:` line whose message matches none of the known key problems or address restrictions.